**`get_test_data` in the Claude Cookbook**

`get_test_data` is a Python helper defined in the Claude Cookbook notebook "Generate synthetic test data for your prompt template", which uses the Claude API through the `anthropic` package. It asks Claude to make up a test case, meaning realistic values for the double-bracketed variables in a prompt template, such as `{{DOCUMENTS}}` and `{{QUESTION}}`. The call passes three arguments in order: the template string, a list of example variable values, and the planning text that describes how those values should look.

```python
result = get_test_data(prompt_template, USER_EXAMPLES, planning_text)
```